An IT administrator has been handed a single installable file holding a local MCP server, and she wants to know what is inside it before rolling it out to her office.

The file is an MCPB bundle, and a `.mcpb` file is a zip archive. The `build-mcpb` skill in Anthropic's mcp-server-dev plugin shows this layout:

```
my-server.mcpb              (zip archive)
├── manifest.json           ← identity, entry point, config schema, compatibility
├── server/                 ← your MCP server code
│   ├── index.js
│   └── node_modules/       ← bundled dependencies (or vendored)
└── icon.png
```

`manifest.json` tells her what the server is, where it starts, which settings it takes and what it is compatible with. The `server/` directory holds the actual code, such as `index.js`, along with dependencies that are either bundled or vendored. The remaining item is the icon, `icon.png`.